In the Claude Messages API, ``all content must be type `text` if `is_error` is true`` is the 400 `invalid_request_error` for a failed `tool_result` whose `content` includes a block that isn't text, an image for instance. A result counts as failed here if it has `is_error: true` or, with async tools, `status: "failed"`. Remove every non-text block from that result's `content`, and describe the failure in text blocks only.